The `pages` parameter of the Read tool in Claude Code, Anthropic's agentic coding tool, selects a specific page range of a PDF to read. It was added in version 2.1.30. An example value:

```
pages: "1-5"
```

The same version changed how large PDFs, meaning those over 10 pages, behave when `@` mentioned: they return a lightweight reference instead of being inlined into context.